**We control reasoning depth on Claude Opus 4.5 with a token budget. After migrating to Claude Opus 5.6, is it the same mechanism?**

It isn't. What you're using on Claude Opus 4.5 is extended thinking, the manual `budget_tokens` mode found on earlier models. Claude Opus 5.6 uses adaptive thinking instead, and it is always on. With adaptive thinking, Claude Opus 5.6 decides for itself how much to think, and the effort parameter is what steers that decision.

Watch the effort default too, since it shifts in the move. On the Claude API, effort defaults to `high` for Claude Opus 4.5 and to `medium` for Claude Opus 5.6. Requests that leave effort unset therefore run at a different level after migration.